A backend developer named Tomás complains that the filesystem tool his team lead approved won't load in Claude Code on his laptop, though it works for everyone else. He had tidied up his launch command and removed a flag he thought was unnecessary.

The lead's allowlist in `allowedMcpServers` contains this `serverCommand` entry, which identifies a local stdio MCP server by how it starts:

```json
{ "serverCommand": ["npx", "-y", "@modelcontextprotocol/server-filesystem", "."] }
```

Claude Code matches such an entry exactly, argument by argument and in order. Tomás's version, `["npx", "@modelcontextprotocol/server-filesystem", "."]`, lacks `-y`, so it fails to match. Adding something fails too: `["npx", "-y", "@modelcontextprotocol/server-filesystem", ".", "--flag"]` has one argument more than the entry and isn't matched either. Tomás restores `-y` so that his command is identical to the approved array, and the server passes the check.